**Q: Our researchers switched to the Claude Science plugin inside Claude. Sessions keep going up in our Claude Science numbers, but the message count is flat. Is something broken?**

Nothing is broken; the counts cover different things. Use of the Claude Science plugin in Claude adds to three counts: active members, sessions and skills. Other counts, messages among them, cover only the standalone Claude Science desktop app.

Since that standalone app has closed and Claude Science has moved into Claude, your team's plugin activity will raise sessions without adding anything to messages. To judge how much the plugin is being used, read active members, sessions and skills, and treat the message count as a measure of the standalone app alone.